`429` isn't proof that your organization went over a Claude Tag API rate limit. That's one cause, but a channel setup request involves a channel lookup that Slack can limit, and this also yields `429`. The handling is identical for both: read the `retry-after` header, wait that number of seconds, and resend the request. The Claude Tag API is in beta and restricted to Claude Enterprise organizations.